A revenue operations manager at a software vendor is browsing for a way to bring business-to-business company data into her conversations with Claude. She wants to know whether an add-on exists for this and where to find it.

The Claude marketplace on claude.com has a plugin page for Phoenix by HG Insights, at https://claude.com/marketplace/plugins/phoenix. The listing's one-line description reads "AI-powered B2B data intelligence & analytics." B2B stands for business-to-business, which matches the kind of data she is after. The page carries an "Add to Claude" link that opens in a new tab. Below the description, the listing names the plugin's 15 tools, among them `company_search` and `contact_search`, so she can check its scope before adding it.